Claude Projects and Claude Skills serve different purposes in the Claude apps. Projects exist to store knowledge that Claude references, such as project specs, meeting notes and research documents. Skills exist to define processes that Claude executes, meaning the specific steps, order of operations and methodology to follow every time. A short way to remember the split is that projects store knowledge while skills perform tasks, although both are ways of giving Claude more context.